Inside the `precondition` attribute of `anthropic_beta_memory` (Anthropic Terraform provider), the name `content_sha256` appears at two levels. The outer one is a required nested attribute block, `precondition.content_sha256`. Within it sits an optional string, also called `content_sha256`, giving the hash that the stored memory is expected to have: 64 lowercase hexadecimal characters. The value typically comes from a prior read or list call, and it can also be computed locally from the UTF-8 content bytes.